**Q: If Claude Code suggests a shell command, do I have to switch to another window and run it myself?**

You don't have to, because Claude Code has terminal access. It can run commands directly from the conversation you're having with it.

For example, if you're working through a bug with Claude Code and want to see whether the tests pass, you can ask it to run your project's test command within that same conversation. This pairs with its file operations, which let it search, read and edit files in your project. A single Claude Code conversation can therefore include both an edit to a file and the command that checks the edit.